No two messages look alike at a vintage camera repair shop's mail-in service: stuck shutters, fungus in lenses, obscure film backs, lost return parcels. The developer has years of labeled tickets but room for only a fixed handful in the prompt sent to `claude-haiku-5-5` through the Claude API.

For highly variable tickets, a classifier can choose its examples per request. The labeled tickets go into a vector database, a store that supports searching by similarity. For each incoming ticket, a similarity search retrieves the most relevant examples, and those are placed in the classification prompt. This addresses the difficulty of fitting enough examples into one prompt. The approach has been shown to improve accuracy from 71 percent to 93 percent, and the classification recipe at https://platform.claude.com/cookbook/capabilities-classification-guide describes it in detail.